**Q: So I've created a Claude LLM object and an embedding object, but when I read the Cookbook's router notebook I don't see them handed to the indices anywhere. How does LlamaIndex get told about them?**

Through the `Settings` object from `llama_index.core`. The Claude Cookbook RouterQueryEngine notebook (March 1, 2024) assigns both models there in Python, along with a chunk size of 512, before building any index:

```python
from llama_index.embeddings.huggingface import HuggingFaceEmbedding
from llama_index.llms.anthropic import Anthropic
from llama_index.core import Settings

llm = Anthropic(model="claude-opus-5-5")
embed_model = HuggingFaceEmbedding(model_name="BAAI/bge-base-en-v1.5")

Settings.llm = llm
Settings.embed_model = embed_model
Settings.chunk_size = 512
```

`Settings.llm` holds Claude Opus 5.5, `Settings.embed_model` holds the HuggingFace embedding model, and `Settings.chunk_size` is set to `512`.